A draft page can be checked for whether it adds information that is unique, verifiable and helpful to both AI and human search. For that check, a Claude marketplace skill takes the draft itself together with primary sources, original data and the audience task. According to the listing for SEO Toolkit & AI Visibility - Automations.app, the plugin that includes it, the skill is called ai-content-evidence-worthiness.